**Two names for one identifier**

The value that identifies a stored file is labeled one way when the Claude Files API hands it out and another way when the Messages API receives it. An upload response calls it `id`. A message that pairs an instruction with the stored PDF passes the same string as `file_id`, as in this Python SDK example:

```python
uploaded = client.files.upload(
    file=("document.pdf", open("/path/to/document.pdf", "rb"), "application/pdf"),
)
file_id = uploaded.id

response = client.messages.create(
    model="claude-opus-5-6",
    max_tokens=1024,
    messages=[{
        "role": "user",
        "content": [
            {"type": "text", "text": "Please summarize this document for me."},
            {"type": "document", "source": {"type": "file", "file_id": file_id}},
        ],
    }],
)
```